Lyft's Claude-powered support system does not keep every case for the AI assistant. When a case requires human judgment, the system routes the customer to a human agent. Safety concerns, complex disputes and situations needing empathy fall into this group. The agent receives an AI-generated summary of the conversation, which helps the agent understand the issue faster.